# Code review: Gradle dependencies and client setup for the Anthropic Java SDK

A pull request adds Claude API access to a Java service and wants the SDK's client-side MCP helpers. Its Gradle change contains a single dependency:

```kotlin
implementation("com.anthropic:anthropic-java-mcp:3.27.0")
```

Its client is built like this:

```java
AnthropicClient client = AnthropicOkHttpClient.builder()
    .apiKey("my-anthropic-api-key")
    .build();
```

**Comment 1: add the main artifact.** `anthropic-java-mcp` is the right artifact for the MCP helpers, but it is an add-on. Add-ons, a category that also includes the cloud platform integrations, are installed together with `anthropic-java`. That main artifact provides `AnthropicOkHttpClient`, which the code above uses. Please declare both:

```kotlin
implementation("com.anthropic:anthropic-java:3.27.0")
implementation("com.anthropic:anthropic-java-mcp:3.27.0")
```

**Comment 2: keep the versions equal.** Both lines say `3.27.0`, and they should stay in step. A later upgrade needs to touch the two entries together. If the MCP helpers are ever dropped, the first line alone is the complete Gradle installation.

**Comment 3: the manual key is valid, but external settings are skipped.** Passing the key through `apiKey(...)` on the builder is a supported way to configure the client by hand. The pull request description says the staging deployment sets `ANTHROPIC_BASE_URL`, though, and this builder chain has no step that loads environment variables. Adding `.fromEnv()` combines system property or environment variable configuration with the manual key:

```java
AnthropicClient client = AnthropicOkHttpClient.builder()
    .fromEnv()
    .apiKey("my-anthropic-api-key")
    .build();
```